**Telling `apc_` from `apr_` in Claude Tag logs**

Two Claude Tag API prefixes differ only in their third letter. An `id` beginning with `apc_` is a Bundle credential and fills `{credential_id}` in a path, while one beginning with `apr_` is a domain entry and fills `{domain_id}`. The remaining path IDs are easier to spot: `btgt_` marks a Bundle target for `{target_id}`, and `capp_` marks a Bundle for `{bundle_id}`. These apply to the beta API, which only Claude Enterprise organizations can call.